**Law enforcement requests to Anthropic: who may ask, and how**

A law enforcement request is the way a law enforcement agent asks Anthropic for records. The agent submits it by emailing Anthropic. One condition applies to the sender: the agent must be authorized to gather evidence in connection with an official investigation. Anthropic PBC discloses account records solely in accordance with its Terms of Service and applicable law, and that limit holds for records requested this way.